**Worked example: from a complaint to a routing decision with Claude**

A customer writes that pop-up ads cover the whole website, that finding the phone number took twenty minutes, and that they need the address on their account. The job given to Claude is classification: analyze the ticket's content and assign it to a predefined category. Categories in a routing system can be based on issue type, urgency, required expertise, or other relevant factors.

Here the prompt lists three valid intents in `<intents>` tags: `Support, Feedback, Complaint`, `Order Tracking`, and `Refund/Exchange`. It permits exactly one per request, whichever applies best. The expected output for this ticket is:

```
<summary>The user requests help accessing their web account information.</summary>
<intent>Support, Feedback, Complaint</intent>
```

The commas in `Support, Feedback, Complaint` belong to a single label, so the one-intent rule holds.

Since the two parts occupy separate XML tags, a regular expression can pull out each independently. In Python:

```python
import re

text = """<summary>The user requests help accessing their web account information.</summary>
<intent>Support, Feedback, Complaint</intent>"""

summary_match = re.search(r"<summary>(.*?)</summary>", text, re.DOTALL)
intent_match = re.search(r"<intent>(.*?)</intent>", text, re.DOTALL)
summary = summary_match.group(1).strip() if summary_match else ""
intent = intent_match.group(1).strip() if intent_match else ""
```

The routing step can then look at `intent` alone to pick who receives the ticket.

This request and its expected output also make a good example to include in the prompt itself. Supplying a few such pairs is called few-shot prompting. The pairs demonstrate the output format, which improves accuracy and consistency.